Someone new to the Claude marketplace plugin Bing Webmaster Tools by Markifact, or anyone who wants guidance on its workflow, has a component meant for that purpose. The listing says it covers discovering and running marketing operations with the Markifact plugin, selecting connections and accounts, and working with files. This onboarding component is called `getting-started`, and it is included alongside `bing-webmaster`.